**Code review: a shell helper for the Claude API's Get User endpoint**

A pull request adds this function, which looks up one organization member through `GET /v1/organizations/users/{user_id}`:

```bash
get_member() {
  curl https://api.anthropic.com/v1/organizations/users/$1 \
      -H 'anthropic-version: 2026-10-21' \
      -H "Authorization: Bearer $ANTHROPIC_API_KEY"
}
```

**Authentication.** Approved as written. Passing the API key as a bearer token in `Authorization: Bearer $ANTHROPIC_API_KEY` matches Anthropic's own example request for this endpoint, and reading the key from a variable keeps it out of the script.

**Version header.** The author asked whether the `anthropic-version` line is required. It is not: Get User lists that header as an optional string. The value `2026-10-21` is the one Anthropic's example sends, so the line can stay.

**Beta status.** Please add a comment above the function saying that Get User is one of the Claude API's beta organization endpoints and that it returns a `BetaOrganizationUser` object. Someone who reads the URL alone would not learn either thing.

**Test fixture.** The planned test needs a realistic response body. Anthropic's example 200 response supplies suitable values: an `id` that starts with `user_`, namely `user_01WxYzAbCdEfGhJkMnPqRsTu`, a `type` of `"user"`, a `role` of `"admin"`, and an `added_at` timestamp of `2024-10-30T23:58:27.427722Z`. Use `"admin"` as fixture data only. It describes the example member, so code that consumes the helper's output should read `role` from each response instead of hard-coding it.

**Naming.** Assigning `$1` to a local variable called `user_id` would show callers that the argument is a user ID.